ChatAndBuild, a no-code AI app development platform, was pushing Claude's capabilities in novel directions as it scaled toward millions of NFAs, according to Anthropic's case study. NFAs is an abbreviation that the study uses without spelling it out. The three directions named were persistent learning, cross-agent collaboration and complex reasoning chains.